Free listeners on a music app can ask Claude to play and skip, while subscribers can also download tracks and build playlists. The Python backend passes `tools=build_tools(user)`, assembling a different list for each account. Although the system prompt is identical for everyone, accounts share no cached input.

A Claude prompt renders in the order `tools`, `system`, `messages`, which puts tools at position 0. Prompt caching is a prefix match, so a difference at the very start invalidates all that follows, including the shared system prompt. When the tool set varies per user, nothing caches across users.

Sending one fixed list, sorted by name, and passing the account tier as message content restores a common prefix:

```python
tools = sorted(ALL_TOOLS, key=lambda t: t["name"])
```

A `cache_control` marker on the last system block then caches the tools and the system prompt together.